**Must I notify ongoing Claude sessions myself after pulling a Bundle from a workspace?**

*Happy to add a step to our pipeline if it's needed.*

Claude Tag does that part. Once you detach a Bundle through the Claude Tag API (beta, available to Claude Enterprise organizations only), it tells the running sessions in that Slack channel or workspace that their access changed. The same notice goes out when you attach one.

The notice isn't a full reset. A Bundle is a named set of access, such as connectors, repositories and plugins, with optional instructions, and running sessions might keep its plugins and instructions after the detach. Claude also retains the Bundle's access through any other attachment that remains, so your pipeline should check for those.